Neither of a board-game publisher's two servers has any streaming line in its settings. Still, the rules-explainer agent on one server gets model replies progressively, and the agent on the other gets each reply whole. The servers differ only in the request format that their model proxies accept.

On a self-hosted Claude Managed Agents server with `inference.provider: gateway`, `inference.gateway.streaming` (`CMA_INFERENCE__GATEWAY__STREAMING`) decides whether the server sends the format's streamed call, so that replies arrive as the model produces them. Its default follows `inference.gateway.format`:

| Format | Streaming default |
| --- | --- |
| `anthropic-messages` | `true` |
| `bedrock-invoke` | `false` |
| `vertex-raw-predict` | `false` |

The publisher's second server uses `bedrock-invoke`, so streaming has to be switched on explicitly:

```yaml
inference:
  gateway:
    format: bedrock-invoke
    streaming: true
```

With that format, the streamed call goes to the configured URL with `-with-response-stream` appended.